# Zoom Meeting SDK and Zoom Video SDK: How the Object Trees Compare

The partner-built Zoom plugin in the anthropics/knowledge-work-plugins repository includes a singleton hierarchy guide for the Zoom Video SDK on Windows. It sets the Video SDK beside the Zoom Meeting SDK on five points.

| Aspect | Meeting SDK | Video SDK |
|---|---|---|
| Root object | `IMeetingService` | `IZoomVideoSDK` |
| Feature access | Controllers, such as `GetMeetingAudioController()` | Helpers, such as `getAudioHelper()` |
| Video subscription | Per-user renderers | Per-user Canvas or Pipe |
| Share subscription | The callback's `IZoomVideoSDKShareAction` | The callback's `IZoomVideoSDKShareAction` |
| Maximum depth | 4 levels | 5 levels |

Share subscription is the only row in which the guide lists the same mechanism for both SDKs. In Video SDK code, a share is displayed with `shareAction->getShareCanvas()->subscribeWithView(hwnd, aspect)`, and its raw data is obtained with `shareAction->getSharePipe()->subscribe(res, delegate)`. Either way, `shareAction` has to be the object that the callback delivered.

The Video SDK's five levels each have a purpose in the guide. Level 1 applies after SDK init and controls your own streams, as in `sdk->getVideoHelper()->startVideo()`. Level 2 applies after the session is joined and gives session info, as in `sdk->getSessionInfo()->getMyself()`. User objects are reached at Level 3, for example with `session->getRemoteUsers()`. Subscribing to video or share happens at Level 4, for example with `user->GetVideoCanvas()->subscribeWithView()`. The deepest level, Level 5, is where raw frames are received, and its example is `pipe->subscribe(res, myDelegate)`.